An error about having too many certificates halts a developer at a recipe app company halfway through rotating the signing authority for Claude's link to the nutrition database. The instinct is to scroll back to step one and begin over.

Starting over is the wrong move for a Claude Enterprise MCP tunnel. A tunnel holds at most two certificate authorities (CAs), and if the setup component stopped at that limit during a replacement, the procedure must not be started again. The developer first makes room: removing one install if two clusters or first hosts each use one of the CAs, and otherwise revoking an unused certificate. Work then resumes at the **Run setup** step.

The old CA fingerprint to use from that point is the one already in the developer's records. It's later compared with the new fingerprint and identifies which CA an Owner revokes.